Stopping a Claude Developer API key starts with deciding whether it might be needed again. To end it for good, choose **Delete** on the Claude Console page at `platform.claude.com/keys/api-keys`. To keep the option of bringing it back, choose **Disable** and later **Re-enable**. Restoring a key this way isn't possible during any period when an organization admin has switched off the setting named **Allow creating new API keys**.